# How to create an admin API key in Claude for Government

An admin API key gives a script read-only access to your Claude for Government organization's audit events, usage reports, or both.

## Before you start

**Check the settings.** In the organization admin portal, Owners, Primary Owners, and tenant administrators can select a read choice only when the matching setting is on. **Compliance activity feed**, which is for the Compliance API, needs the **Compliance API** setting. **Usage and cost reports**, which is for the Analytics API, needs the **Analytics API** setting.

**Decide what the tool needs.** You can't edit what a key reads once it exists, so settle on one choice or both before you create it.

**Count your active keys.** An organization can hold up to 50 active keys in total, whatever each one reads. Keys that you've revoked don't count toward the 50.

## Steps

1. Open the organization admin portal and go to **Settings > Admin API keys**.
2. Under **This key can read**, make sure that **Compliance activity feed**, **Usage and cost reports**, or both are selected.
3. Enter a name for the key and click **Create key**.
4. Copy the key and store it somewhere safe.
5. Click **Done**.

> **Warning:** The full key appears only once, so copy it before you click **Done**. If you lose it, create a new key and revoke the old one.

Because the read choice is permanent, a key created with the wrong selection also has to be replaced with a new key that has the right boxes selected.